An app revokes a token it stored some time ago, and the person's newer tokens keep working. In the beta for signing in with Claude, this happens when the revoked token is from before the person's latest sign-in with `offline_access`. Ending everything at once takes either the newest refresh token or its accompanying access token. Revoking one of those ends the sign-in connection, the link between person and app that a sign-in with `offline_access` makes, and all access and refresh tokens go with it.